`uncached_input_tokens` is a measured count of Claude API input that was not served from cache, and it mixes two different things. One is stable prefix content that could be cached. The other is payload unique to each request, which can never be cached. The number alone does not reveal the proportions. Sizing the prompt-caching savings ceiling requires blending it with a profile of the application's code, which shows how much of each request is shared and byte-stable.